**Q: The reviewer note says the cites came from training knowledge. Short on time here, so which ones do I check first?**

The worker-classification skill in Anthropic's claude-for-legal employment-legal plugin names four kinds of pinpoint citation as carrying the highest fabrication risk in classification analyses. They are codifications of the ABC test, state carve-out subsections (its example is California Labor Code §§ 2775/2776/2783), element counts in B2B (business-to-business) exemptions, and purpose-specific test selection, meaning which test was chosen for which legal purpose. The skill's sample Sources line, used when no research connector is connected and cites come from training knowledge, tells the reviewer to "spot-check those first."